# Worked example: changing the IAM role of a Bedrock agent in Terraform

A team manages a Claude Managed Agents agent on Amazon Bedrock with the `anthropic_beta_bedrock_agent` resource of the Anthropic Terraform provider. It wants sessions to run under a different IAM role. The current setting is:

```terraform
execution_identity = {
  aws_role = { role_arn = "arn:aws:iam::111122223333:role/ExampleAgentRole" }
}
```

**Is an edit needed at all?** `execution_identity` is the role a session can take when its create-session request names no role. It does not restrict sessions to that role. If the team only wants certain sessions under another role, those create-session requests can name it, and the agent stays as it is. If the team means the execution role of the session's sandbox, this argument is the wrong place, because it is not that role.

**What an edit costs.** Suppose the team does want a different role for requests that name none. This argument has no in-place update: a new value makes Terraform replace the resource, which means destroying it and re-creating it.

**What stands in the way.** `deletion_protection` defaults to `true`, and while it is on, Terraform refuses to destroy or replace the agent. Destroying or replacing an agent archives it.

**The sequence.** First, the team turns protection off and applies that change:

```terraform
deletion_protection = false
```

Only after that apply does it edit the role and apply again:

```terraform
execution_identity = {
  aws_role = { role_arn = "arn:aws:iam::123456789012:role/my-agent-runner" }
}
```

The same first step is needed before destroying the agent outright.